# Questions and Answers on the ip-legal Infringement Triage

These answers describe the `infringement-triage` skill in the ip-legal plugin of Anthropic's claude-for-legal repository, which instructs Claude to flag factors without reaching a finding.

**What counts as trade secret misappropriation?**
The skill describes it as acquiring a secret by improper means, or disclosing or using it in breach of duty. It cites 18 U.S.C. § 1839(6) for improper means, which include espionage (electronic or otherwise), theft, bribery, misrepresentation, and breaching or inducing a breach of a duty to maintain secrecy.

**Can related state claims be brought alongside a trade secret claim?**
That depends on the jurisdiction, so Claude is told to flag it. Unfair competition, conversion and breach of confidence might be preempted by the Uniform Trade Secrets Act (UTSA). Contract claims survive in some jurisdictions, and others preempt most tort claims resting on the same facts.

**How is the memo organized?**
It runs through Posture and scope, Factor analysis, Defenses and thresholds, What cuts which way — summary, Recommended next steps, and Citation verification. The opening section captures the party posture (senior or accused), the right, the jurisdiction, the governing framework, the limitations or laches clock, and the exhibits reviewed.

**Which defenses can appear?**
They depend on the mode. The template lists consent, license, laches, the statute of limitations, preemption, reverse engineering, invalidity, inequitable conduct, the § 512 safe harbor, the registration prerequisite and the dilution fame threshold.

**Can the citations be relied on as written?**
No. The memo says that every case, statute, registration number, claim quote and exhibit must first be verified against the authoritative source. Current controlling authority must also be confirmed, because tests differ by circuit and change over time.